**Q: Some tools on our MCP server come with a UI and some don't. Is there a quick way to get just the names of the ones that do, so I can smoke-test them?**

Run the MCP Inspector CLI's `tools/list` method with `--app-info`, then filter with `jq`. A tool's UI is called an MCP App, and `--app-info` probes for it:

```bash
mcp-inspector --cli "$URL" --transport http --method tools/list --app-info \
 | jq -r 'select(.hasApp) | .toolName'
```

The filter keeps the entries where `hasApp` is set and prints each `toolName`, which gives you the list of tools to smoke-test. If `mcp-inspector` isn't installed globally, start the command with `npx @modelcontextprotocol/inspector` instead.